**Does tool output leave your host?**

Yes. When a Claude Managed Agents tool call runs on a machine you control, its input and output still travel to Anthropic, where the model runs, receives the result, and decides what to do next. The skills and memory stores found on your host are a copy held for that session, while Anthropic is the party that stores them. This division of responsibilities describes the beta feature known as self-hosted sandboxes.